**Reviewing a teammate's PR: is `mcp_servers` alone the whole declaration?**

*They added GitHub's MCP server to our Claude Managed Agents agent in Python, but only under `mcp_servers`. It looks incomplete to me.*

You're right to flag it. The declaration has two parts in `client.beta.agents.create`: the server entry, and an `mcp_toolset` entry in `tools` whose `mcp_server_name` repeats the server's `name`.

```python
agent = client.beta.agents.create(
    name="GitHub Agent",
    model="claude-opus-5-6",
    mcp_servers=[{
        "type": "url",
        "name": "github",
        "url": "https://api.githubcopilot.com/mcp/",
    }],
    tools=[{"type": "mcp_toolset", "mcp_server_name": "github"}],
)
```

Both places say `"github"`. No credential belongs here, since the OAuth credential arrives through `vault_ids` at session creation. Check the environment too: under `limited` networking, set `allow_mcp_servers: true` or list the server's domain in `allowed_hosts`, or creating the session fails with a 400.